In the Anthropic Rust SDK, `client.beta().organization().telemetry_destinations().workspaces()` is the beta resource for the workspaces of one telemetry destination. It has three methods: `list`, `add` and `remove`. The `list` method takes `WorkspaceListParams` and calls `GET /v1/organizations/telemetry_destinations/{destination_id}/workspaces`. Awaiting that call returns `Page<BetaTelemetryDestinationWorkspace>`, a page of the destination's workspace records.

```rust
// params: WorkspaceListParams
client
    .beta()
    .organization()
    .telemetry_destinations()
    .workspaces()
    .list(params)
    .await
// returns Page<BetaTelemetryDestinationWorkspace>
```